**Q: Our company sends all model traffic through a central gateway that adds the AWS credentials itself. How do I make Claude Code use Mantle through it without signing requests on my laptop?**

Turn off client-side authentication and point Claude Code at the gateway. Mantle is the Amazon Bedrock endpoint that serves Claude in the native Anthropic API shape, and three variables configure this route:

```bash
export CLAUDE_CODE_USE_MANTLE=1
export CLAUDE_CODE_SKIP_MANTLE_AUTH=1
export ANTHROPIC_BEDROCK_MANTLE_BASE_URL=https://your-gateway.example.com
```

With `CLAUDE_CODE_SKIP_MANTLE_AUTH=1`, requests leave Claude Code carrying neither SigV4 signatures nor `x-api-key` headers. This setup is meant for an LLM gateway that injects AWS credentials server-side, as yours does. Substitute your gateway's real address for the example URL. PowerShell users set the same three names with `$env:`.